# Troubleshooting: Claude for Outlook data is still there after a deletion was expected

These entries cover Claude for Outlook, part of Claude for M365, which keeps its data in local browser storage on the device.

**The add-in says some writing data could not be deleted.**
You selected "Delete what Claude has learned about my writing" before Office identified the signed-in user to the add-in. Data filed under an earlier Office identity might belong to someone else, so the add-in left it. Close and reopen the add-in, then repeat the deletion.

**The draft preferences summary is still in the Instructions field.**
That same delete action skips the summary if its marker lines or its opening words have been edited, or if a line has been added between them. The writing-style note that versions from April 13 to 17, 2026 added is handled differently: it is removed along with anything else between its marker lines.

**A Claude account sign-in ended, but Outlook conversations remain.**
A sign-in that is revoked, expires, or ends on a network failure deletes nothing by itself. The data stays until a user signs out, or until a different Claude account opens Claude for Outlook and selects "Delete and continue".

**A different account opened Outlook and no switch was noticed.**
Detection works only when the previous account was signed in on an add-in version that has this deletion behavior.

**A sign-out or account-switch deletion was interrupted.**
The add-in tries again the next time a task pane opens. It does so up to five times.